"Delete Code Artifact" belongs to the Apps group of endpoints in the Claude Compliance API. It uses the DELETE method on the path of a single Artifact, which `artifact_id` identifies:

```
DELETE /v1/compliance/apps/code/artifacts/{artifact_id}
```

Calling it permanently deletes the Code Artifact together with all of its versions. The operation is destructive and cannot be undone.